**Decision guide: handling numbers under the competitive-analysis skill**

The competitive-analysis skill in Anthropic's anthropics/financial-services repository gives Claude rules for the figures that go into a competitive landscape deck. Each situation below has its own rule.

**The user uploaded an Excel or CSV file of competitor data.** Confirm the mapping of columns to metrics before pulling any numbers. After that, carry the values over exactly as they appear. Do not recalculate them and do not round them again.

**Two documents disagree.** Prefer the one that ranks higher on this list:

1. 10-Ks and annual reports, which are audited.
2. Earnings calls and investor presentations, which are management commentary.
3. Sell-side research, which consists of analyst estimates and is useful for sizing private companies.
4. Industry reports, such as those from McKinsey or Gartner, for market sizing and trends.
5. News, used for recent developments only and verified against primary sources.

**Competitors report on different periods.** All competitor metrics should come from the same fiscal year. An exception has to be flagged explicitly, as in "FY24" vs "H1 2024".

**Competitors define a metric differently.** Apply the same metric definition to every competitor.

**A competitor is international.** Convert its figures to USD, and note both the exchange rate and its date.

**A figure is missing.** Show "-" or "N/A". The cell is never left blank.

**A figure is an estimate.** Mark it with the "[E]" flag.

**A number is ready to go on a slide.** Give it a citation. The skill requires one for every number, in this form:

```
[Company] [Document] ([Date])
```